# Support desk: four tickets about the Anthropic Terraform provider

**Ticket 1: "I removed an `anthropic_federation_rule` block, and now the plan fails."**
The rule has `deletion_protection`, an argument that defaults to `true` and prevents destroying or replacing a resource. The provider finds the setting in state, so erasing the block doesn't erase the protection, unlike `lifecycle { prevent_destroy = true }`. Nothing was destroyed. Running `terraform destroy` would fail at the plan in the same way.

**Ticket 2: "Forcing a new service account fails at the create step."**
The resource has `create_before_destroy`, so in a forced replacement Terraform makes the new account while the old one is still unarchived. A name can't be shared by two service accounts that aren't archived. In the apply that performs the replacement, change `name` so that the new account has its own.

**Ticket 3: "Can my first plan on Claude Platform on AWS create the workspace that the provider block names?"**
No. On that platform, and on Claude Models on Google Cloud (Anthropic managed), `workspace_id` replaces `organization_id` and selects the workspace that the provider acts in. That workspace has to exist ahead of `terraform plan`. For permission problems, check your cloud's IAM, which determines what the credentials can reach. `workspace_id` doesn't.

**Ticket 4: "Which Managed Agents types can I use on Claude Platform on AWS?"**
You can use `anthropic_beta_agent`, `anthropic_beta_environment`, `anthropic_beta_vault`, `anthropic_beta_vault_credential`, `anthropic_beta_memory_store`, `anthropic_beta_memory`, `anthropic_skill` and `anthropic_beta_skill`. The `beta_` types call beta APIs. The Google Cloud platform accepts those eight plus `anthropic_beta_deployment`, which isn't listed for AWS.